**Q: I'm modeling money values from the Claude API's beta types. My understanding is that the currency type only allows US dollars. Have I got that right, and which type holds the amount itself?**

Yes, that's correct. The Claude API's Beta reference gives `BetaCurrency` exactly one value:

```
BetaCurrency = "USD"
```

The amount is represented by a separate type, `BetaMonetaryAmount`. It is an object, described as "A monetary amount in a specific currency." So there are two types to keep apart: `BetaCurrency` names a currency and has the single value `"USD"`, while `BetaMonetaryAmount` is the object for an amount of money in a specific currency.